While reviewing a client's books, an outside reviewer finds a single monthly ledger line that stands for many small transfers, and he wants to see the individual transactions behind it. The line was produced by a TRES Finance rollup rule, which aggregates repetitive sub-transactions into one entry per interval. A rollup is non-destructive, so the original raw sub-transactions are always preserved.

Claude cannot fetch this detail for him through the TRES Finance MCP connector. The tres-rollup-rules skill in the TRES Finance plugin for Claude Code counts viewing the rollup breakdown among the things not available via MCP. The detailed breakdown of which raw transactions were aggregated is in the Rollup Breakdown report in the TRES dashboard, and that report is where the reviewer has to look. Through the connector, Claude can still list the rule itself with its filters and interval.